Three analysts at an insurance company chat with Claude in a small Slack group message, and one of them rewrites its instructions there. The developer who locked manual edits is puzzled, since the same edit failed on the claims channel an hour earlier.

Both outcomes follow the rules of Claude Tag read-only mode, in the beta Claude Tag API for Claude Enterprise organizations only. With the mode on, manual changes to `instructions` or `model` are refused, with one exception: a change made in Slack on a group direct message goes through. The claims channel isn't a group direct message, so its edit was refused.

The environment setting, `environment_id`, has its own exception. Manual changes to it are refused, except to start or stop using a self-hosted runner pool. An allowed change of either kind can replace an API-written value, because the later change wins.